**As I understand it, the e-sign part of Automations.app's Claude plugin deals with documents both before and after they're signed. Correct?**

Yes, that matches the listing. The `esign-proposals-and-documents` component of the Proposal & eSign Proposals plugin, made by Automations.app and listed in the Claude marketplace, has tasks on both sides of the signature. Before signing, it prepares proposals, contracts and documents for e-sign, and it plans the signer order and the signature fields. After signing, it reviews signed PDF evidence. The listing gives it one further task, which is to identify eIDAS questions; the plugin's overall description phrases this as identifying when eIDAS requirements need a closer look.